**I just started with Claude Code, and my project is mostly plain JavaScript with a few `.mjs` and `.jsx` files. I assumed the typescript-lsp plugin only handles `.ts` files, given the name. Is that right?**

No, that assumption is mistaken. The typescript-lsp plugin from Anthropic's `claude-plugins-official` repository is a language server plugin for both TypeScript and JavaScript, and it supports eight file extensions: `.ts`, `.tsx`, `.js`, `.jsx`, `.mts`, `.cts`, `.mjs`, and `.cjs`. Your `.js`, `.mjs` and `.jsx` files are all on that list. The code intelligence that the plugin provides to Claude Code includes go-to-definition, find references, and error checking.